A bootcamp student, Kofi, copied the sample `weather-server-typescript` MCP server from the `modelcontextprotocol/quickstart-resources` repository to practice publishing to the MCP Registry (in preview). Opening `package.json`, he sees that the project is still called `mcp-quickstart-ts` and has an empty description. Those values belong to the sample, so he edits `name`, `version` and `description` and adds a `repository` object:

```diff
 {
-  "name": "mcp-quickstart-ts",
-  "version": "1.0.0",
+  "name": "@my-username/mcp-weather-server",
+  "version": "1.0.1",
   "main": "index.js",
```

```diff
   "license": "ISC",
-  "description": "",
+  "repository": {
+    "type": "git",
+    "url": "https://github.com/my-username/mcp-weather-server.git"
+  },
+  "description": "An MCP server for weather information.",
   "devDependencies": {
```

Wherever `my-username` appears, Kofi writes his own username, so that the package he later publishes to npm carries his information instead of the sample's.